For a baseline-only eval of a Claude app, `results.jsonl` and the `traces/` directory are everything the runner has to produce. The first holds per-case scores and the second holds per-case transcripts. The non-baseline files, namely `change.md`, `change.patch` and the before/after snapshots, start to matter once a `v1/` directory is added, whether by hand or by `/claude-api hillclimb`. This applies to evals built with `/claude-api build-eval`.